A developer who wants a Claude Managed Agents session to stay responsive during a slow deploy can get that behavior on three platforms: Claude Platform on AWS, the Claude API, and Claude Models on Google Cloud (Anthropic managed). The feature that provides it is called async tools. Whichever of the three platforms the developer picks, async tools are in beta there.